**Q: Users keep dismissing the "Switch and restart" prompt in Claude Desktop. Should I add `disableDeploymentModeChooser` to our profile to force it? We use the Enterprise Admin Console, and the profile has just app-behavior keys.**

No, that would work against you. Setting `disableDeploymentModeChooser` to `true`, or `deploymentMode` to `3p` or `1p`, makes the profile the device's whole configuration, and the device stops using the admin console.

Leave the profile as it is and require users to switch to your organization instead. Go to **Organization settings > Desktop 3P > Connection** and turn on **Require this organization in Claude Desktop** under **Desktop sign-in**. That removes **Not now**. The prompt appears the next time Claude Desktop starts or the user signs in, and it can't be dismissed.